**A failed request after the exemption was expected**

An engineer's test call from a Legacy zero data retention workspace fails, although the company finished setup after its Enterprise Frontier Safeguards (beta) application was approved. Before concluding that the exemption never arrived, the engineer should check the test itself. Was the workspace in an internal use organization, and is the model among the supported Covered Models, the models that require data retention? The data retention exemption doesn't support every model, and an unsupported one fails exactly as it would with no exemption. Both situations surface as the same data retention error.